**Attached skills versus repository skills in Claude Managed Agents: what's the actual difference, and must I pick one?**

They differ in where they are configured. Attached skills belong to the agent definition: you list them in the `skills` array passed to `client.beta.agents.create()`, as pre-built Anthropic skills or custom skills from the Skills API. Repository skills come from the session side: a `github_repository` resource mounts a repo, and its root `.claude/skills` directory is scanned at session start. That route is limited to cloud sandboxes and loads files as unreviewed instructions, so use trusted repositories only. You don't have to choose in Managed Agents (beta). An agent can have `xlsx` attached and also use skills from a mounted repository in the same session.